# Practice Problems: Removing Model Calls from Claude API Workloads

**Problem 1.** A shipping agent calls Claude to rewrite dates into another format, find a warehouse name from its code, and add up parcel weights. What should change?

*Answer.* All three steps move into application code. A format conversion, a lookup by key and arithmetic the application can do require no model call.

**Problem 2.** An agent downloads a long series of sensor files through a tool, one call per file, with no reasoning between calls. Which feature fits?

*Answer.* Programmatic tool calling. Claude writes one script that makes all the calls, and the model is not sampled again until the script finishes.

**Problem 3.** A debugging agent reads a log, decides from its contents which file to open, and repeats. A second agent makes only two small calls. Would programmatic tool calling help either?

*Answer.* Very little. The feature has a fixed overhead. A job of a few small calls gains little, and the same holds when each call depends on reading the last result.

**Problem 4.** A publisher needs short descriptions for thousands of unrelated photo captions, and only the job's finish time matters. Name two levers and the resulting ceiling.

*Answer.* Run the independent tasks concurrently, and pack several captions into each request where the task allows. Rate limits then bound how quickly the job can finish.

**Problem 5.** After packing, the job ends sooner. Is the change ready to ship?

*Answer.* Not yet. Packing changes what the model reads, so quality per caption must be checked on an eval, a scored set of test items.